A developer with working Google Cloud credentials still needs the right IAM role for the Claude offering they plan to call, because access is granted one offering at a time. To let them use Claude models on Google Cloud's Agent Platform, which is Claude Models on Google Cloud (Google managed), grant Agent Platform IAM roles. The Anthropic-operated Claude API, which is Claude Models on Google Cloud (Anthropic managed), has its own roles: `roles/claude.viewer`, `roles/claude.user` and `roles/claude.admin`.